**Connect tokens** is the section of a tunnel's page where replacement tokens for a Claude Enterprise MCP tunnel are created after a connect token leaks. An Owner (Owner or Primary Owner) reaches that page from **Organization settings > Tunnels** in claude.ai. The Owner creates one new token for each cluster or host that used the leaked one and sends it through the organization's secrets manager. The engineer who runs the tunnel stack then deploys each token.